**Q: I'm new to batch jobs with the Zoom plugin's scribe skill. How do I say where the input lives and where the transcripts should end up? And who gives me those locations?**

Two environment variables carry those locations. The scribe skill's reference, in the partner-built Zoom plugin in Anthropic's knowledge-work-plugins repository, lists them among its batch / S3 variables:

- `S3_INPUT_URI` holds the input prefix or file URI, so it can point to a path prefix or to a file.
- `S3_OUTPUT_URI` holds the output transcript destination.

For batch jobs, each is marked "Usually" required, which stops short of always. As for where the values come from, the reference points to "your cloud storage path design." You take both URIs from the way you have laid out your own storage.